A test that edits a conversation's history, replays its thinking blocks and gets a 200 proves little about future Claude requests. The next call could be refused with the preserved-thinking 400, and moving the workload to a new organization or cloud account carries no promise either. This uncertainty covers every model except Claude Opus 5.6, Claude Sonnet 5.6, Claude Fable 5.2, Claude Mythos 5.2 and Claude Mythos 5.1, though newer Bedrock and Vertex accounts (first Claude use on or after August 31, 2026) do get the 400. It arises when a request leaves `prefix_mismatch_behavior` unset.